A link should always describe its target instead of reading "click here", emphasis takes bold, and titles or terms take italic. Alongside those rules, a style guide addresses when H1, H2 and H3 headings apply, what image alt text requires, how callout or highlight boxes are used and, for technical brands, how code is formatted. Together these make up the formatting conventions in the brand-review skill, which Anthropic ships in its Marketing plugin.